**Q: My understanding is that the Zscaler plugin for Claude can list the software installed on our devices and narrow it down to one department. Have I got that right?**

You have. The `zdx-audit-software-inventory` skill audits software across an organization's devices using data from ZDX, Zscaler's digital experience product. It lists installed software and can filter by location, department or user, so department is one of three available filters. It can also drill into the details of a specific software version. A related slash command, `/audit-software`, audits software inventory across devices with ZDX data as well, and the Claude marketplace listing gives its purpose as compliance and vulnerability assessment.